**Row 8: a control attested as Failed**

Row 8 of the Security posture decision table (Compliance API daily check) applies when the newest stored `attested`, `changed`, or `renewed` activity is Failed (`control_failed`) and `attestation` is `null`. The `status` must be one of three: `failed`, any status that the automatic check gives, or `not_attested` from the end date (`review_date`, in UTC) onward. The verdict is Expected, with nothing to compare. One action remains: act once when `status` leaves `failed` from the end date on.